A budget's `amount` in Claude Managed Agents (beta) has two formatting rules. It is counted in whole US cents, and it is sent as a string. A session cap of $1.25 USD is therefore `"125"`, with quotation marks and without a decimal point. The string form has a purpose: because the API accepts a string and not a number here, no floating-point rounding is ever applied to the value.